**Q: New to Claude Code. Does `bareElicitationCapability` go at the top of `.mcp.json` or somewhere else?**

It's a per-server field, so it goes inside the entry of the server that needs it. Here it is set for one HTTP server named `inventory`:

```json
{
  "mcpServers": {
    "inventory": {
      "type": "http",
      "url": "https://mcp.example.com/mcp",
      "bareElicitationCapability": true
    }
  }
}
```

The field is for MCP servers built on Java MCP SDK 0.11.0 through 0.17.0, which refuse Claude Code's connection because they can't parse the `form` and `url` elicitation modes in its handshake. It requires Claude Code v2.1.281 or later and also works on stdio, `sse`, and `ws` entries. Restart Claude Code after saving, and delete the field when the server is upgraded.